Leaving a laptop awake so that recurring work gets done is unnecessary with Claude Cowork. The computer can be asleep and every other device can be offline, and the work still runs. The feature behind this is scheduled tasks, which execute in the cloud on Anthropic's servers rather than on the person's own machine.